**I assumed the model always reproduces my tool names exactly, so my agent loop aborts on any unknown name. Claude Sonnet 5.5 just called `bash` when I declared `Bash`. Did I break my tool definition?**

What you saw matches known behavior. Claude Sonnet 5.5 occasionally calls a declared tool by a name that differs only in letter case, and `bash` for `Bash` is exactly that pattern. It can also send a parameter you defined under a slightly different name. Your harness, meaning the code that executes tool calls and returns results, shouldn't treat these near misses as fatal. Instead of aborting the run, either accept the call when it clearly matches one tool, or send back an error result giving the exact name you expect.